# How to read a paused, non-streamed Resumable Messages response

Resumable Messages (beta on the Claude API, header `resumption-2026-10-08`) lets a turn pause and continue in a later request. These steps cover a response that arrived without streaming and stopped at `max_tokens` or at the server timeout.

**1. Look for the token.** Read `stop_details.resumption`. The turn can be resumed when the value looks like this:

```json
{"type": "available", "token": "..."}
```

Match on `available` exactly. You may also see `unavailable`, or `available_on_other_model` after a refusal, and further types can be introduced later. The `stop_details` object itself is always present when the feature is enabled.

**2. Keep `content`.** A block is one unit of model output, such as a piece of text or a tool call. At a pause, `content` contains only blocks that finished. If the stop came before any block finished, `content` is empty.

**3. Treat `incomplete_content` as a preview.** This list shows the block that was cut off, beginning at that block's start. The item's type joins the prefix `incomplete_` to the block's own type, so an interrupted text block is reported as `incomplete_text`. When the stop falls between two blocks, nothing was cut off and the list is empty.

**4. Leave `incomplete_content` out of the next request.** The field is informational. Resuming does not depend on it, and its items must never be placed in `messages`.

Suppose a response finished one text block and stopped partway through a second. The first block is in `content`, and the partial second block is an `incomplete_text` item in `incomplete_content`. The partial item stays out of what you send back.